# Comparison: how three litigation-legal skills deal with a missing legal hold

In Anthropic's claude-for-legal repository, the litigation-legal plugin tracks matters in a log file, `_log.yaml`. A legal hold is a notice directing custodians to preserve material relevant to a matter. Three skills touch the case where no hold has been issued, each in a different way.

| Skill | Its role | What it does about a missing hold |
|---|---|---|
| `/matter-intake` | Opens a matter | Ends by offering `/legal-hold --issue` when `legal_hold.issued == false` |
| `portfolio-status` | Produces the portfolio rollup | Flags "Hold not issued on active litigation." |
| `legal-hold` | Issues, refreshes, releases and reports on holds | Resolves the flags that `portfolio-status` raises |

The difference is between prompting, flagging and resolving. Intake prompts at the start, with an offer that depends on the log row showing no hold issued. The rollup flags active litigation that lacks a hold. The `legal-hold` skill writes the hold notice that clears the flag.

The `legal-hold` skill also has a reporting view. Its `--status` mode reads `_log.yaml` and reports on holds across the whole portfolio. There are two ways to reach it:

- Typing `/legal-hold --status` with no matter slug, as a separate command.
- Running `/portfolio-status`, which invokes it as one section of the rollup.

Within that report, the "Attention" section lists active matters with no hold issued and puts those rated high or critical risk first. The same section carries three other lists: refreshes that are overdue because `next_refresh` is earlier than today, refreshes due within 30 days, and closed matters whose hold remains active and should be considered for release.